**Whiteboards and Sheets in the compliance activity feed**

Anthropic's built-in Artifact types include Whiteboards and Sheets, and a Claude organization has a setting for each that lets members create them. A change to either setting is reported by the Compliance API at `GET /v1/compliance/activities`, inside the `updates` array of a `ClaudeOrganizationSettingsUpdated` activity, with boolean values that may be null. The Whiteboards change is typed `artifact_type_whiteboard_enabled`, with a singular "whiteboard", and the Sheets change is typed `artifact_type_sheets_enabled`.